**Session (Claude Managed Agents)**

A session in Claude Managed Agents is what results from combining an agent (model, system prompt, tools, MCP servers, and skills) with an environment (a configured container template). The application attaches its data to the session as resources. It then drives the session by sending events, which are messages between the application and the agent, and by reading back the event stream.